**What is an admin supposed to do if PHI gets posted in a Slack channel that Claude Tag can read? Should the email to Anthropic include what was posted?**

Follow Anthropic's steps for protected health information (PHI) posted where Claude can read it. Carry them out alongside your own incident-response, HIPAA, retention and legal-hold obligations, which still apply.

Don't include what was posted. When you email Anthropic as part of those steps, leave the PHI itself out of the message. Claude Tag is not a HIPAA-eligible service under Anthropic's Business Associate Agreement (BAA), and it retains channel memory and session transcripts.